**`/cd` and the moved-project-folder warning in Claude Code**

`/cd` is the command that restores a project's settings after moving or renaming the project folder has made them stop applying. Hooks are one example of such settings. Claude Code 2.1.361, released January 6, 2027, added a warning for this situation, and the warning shows the `/cd` command to run.